Seeing `"pause_turn"` in the `stop_reason` field of a Claude API response means that the server halted its own work on the turn before finishing. It applies to requests that use server-side tools, such as code execution or web search, which run on Anthropic's infrastructure rather than in your code. For those requests the API runs a server-side sampling loop, and that loop has an iteration limit. Reaching the limit produces this stop reason, and the client can send another request to resume the turn.